Some laptops at Omar's robotics company haven't updated Claude Code in months. He has written a careful policy and worries that those old installs don't understand parts of it. So far his fix has been a chat reminder asking people to upgrade.

Claude Code managed settings, the admin-owned policy, offer a version floor through `requiredMinimumVersion`:

```json
{
  "requiredMinimumVersion": "2.1.309"
}
```

With the key set, Claude Code refuses to start on a version below the floor. That keeps out older builds that lack some managed settings or enforce them less completely.

One gap remains for Omar's oldest machines. The key arrived in a build from early June 2026, and it works only on that build and later ones. An install that predates it isn't stopped by the floor.